`release-notes/system-prompts/claude-fable-5-1` is the path, under the Claude Platform documentation, where Anthropic publishes the system prompt for Claude Fable 5.1. The full address is https://platform.claude.com/docs/en/release-notes/system-prompts/claude-fable-5-1. What appears there is the prompt that this model uses on claude.ai and in the Claude apps. Claude Fable 5.1 (model ID `claude-fable-5-1`) was released on September 1, 2026, and it is now a legacy model, with Claude Fable 5.2 as the current Fable model.